**Must I rewrite every `throw new Error()` in my tools?**

*Our tool functions, defined with `betaZodTool` in the Anthropic TypeScript SDK, throw ordinary errors everywhere. I heard the model only learns about a failure through `ToolError`.*

Both kinds report the failure from a tool's `run` function. When a plain `Error` is thrown, its message is converted to a text content block, so your existing throws already tell the model what happened.

`ToolError`, imported from `@anthropic-ai/sdk/resources/beta/messages`, is the SDK's class for reporting a tool error back to the model. Give it a string or text blocks and nothing else, because the Claude API rejects an error result with any other content. To show the model an image of a failure, return the image from `run` instead of throwing.